A data engineer at an online tutoring company is adding a warehouse table behind a pipeline that already collects Claude API spending, and he needs to know which columns each spending row requires. The pipeline reads Get Cost Report (`GET /v1/organizations/cost_report`), where each daily bucket has a `results` array of cost items. An item carries eleven fields: `amount`, `context_window`, `cost_type`, `currency`, `description`, `inference_geo`, `model`, `service_tier`, `speed`, `token_type` and `workspace_id`.

`amount` and `currency` are always strings, while the other nine can be `null`, so those columns must be nullable. For example, `description` and `cost_type` are `null` unless the request groups by description. A bucket may hold several items when `group_by[]` is set. The endpoint belongs to the legacy Usage and Cost API, and new integrations should use `GET /v1/organizations/analytics/cost` instead.